To put External Storage to use, an organization attaches it to a workspace. Anthropic then writes inference data from that workspace to the bucket in the organization's own cloud account. With the Anthropic Terraform provider, where the storage is `anthropic_beta_external_storage`, the attachment is made on `anthropic_beta_workspace` through `inference_data_privacy`.